**An agent with no shell, file or web tools, just one lookup**

Built-in tools reach a Claude Managed Agents (beta) agent through a toolset entry in `tools`. Leave that entry out and list one definition of your own, and the agent has only your operation. This Python SDK call does so on `claude-opus-5-6`, taking a city name as input:

```python
agent = client.beta.agents.create(
    name="Weather Agent",
    model="claude-opus-5-6",
    tools=[{
        "type": "custom",
        "name": "get_weather",
        "description": "Get current weather for a location",
        "input_schema": {
            "type": "object",
            "properties": {
                "location": {"type": "string", "description": "City name"},
            },
            "required": ["location"],
        },
    }],
)
```

The value `"custom"` in `type` marks the entry as a custom tool, which your code runs.